**Builder chain for a schema-constrained request in Rust**

*I've got a prompt string and a schema ready. Which methods do I chain to make the params for Claude?*

Start from `MessageCreateParams::builder()` and finish with `.build()`. For structured outputs in the Claude Rust SDK, two values need preparing first: a user message and a `JsonOutputFormat` that wraps your raw JSON schema.

```rust
let format = JsonOutputFormat::new(schema);
let question = MessageParam::user(prompt);

let params = MessageCreateParams::builder()
    .model(Model::ClaudeOpus5_6)
    .max_tokens(1024)
    .messages([question])
    .output_config(OutputConfig::new().format(format))
    .build();
```

`schema` here is a `json!({...})` value. The format isn't handed to the builder directly; it's set on `OutputConfig::new()`, and that config is what `.output_config()` receives. The message goes into `.messages()` inside an array, and `Model::ClaudeOpus5_6` selects `claude-opus-5-6`.